The Model Context Protocol (MCP) provides what Anthropic calls a parallel interface designed for AI interaction, in contrast to traditional software, which is built for humans using web interfaces. Anthropic says this allows applications to become AI-native and leads to better, more reliable integrations between AI models and existing tools. It also calls MCP a foundational protocol for agents, stating that as more applications adopt it, AI agents that independently handle complex, multi-step workflows become increasingly practical.